Labeling one part of the output "Thinking" and another "Answer" requires telling the blocks of a Claude Messages API response apart, since the first block isn't always the answer. In the Python SDK, request summaries from Claude Opus 5.6 (`claude-opus-5-6`) with adaptive thinking, where Claude adapts the amount of reasoning to the request. Then walk through `response.content` and choose which attribute to print by matching on `block.type`.

```python
client = anthropic.Anthropic()

prompt = "A $120 jacket is 25% off. With a $15 coupon and 8% tax, what is the lowest total?"

response = client.messages.create(
    model="claude-opus-5-6",
    max_tokens=16000,
    thinking={"type": "adaptive", "display": "summarized"},
    messages=[{"role": "user", "content": prompt}],
)

for block in response.content:
    match block.type:
        case "thinking":
            print(f"Thinking: {block.thinking}\n")
        case "text":
            print(f"Answer: {block.text}")
```